**Workato customers: Claude in sales and IT service management**

Workato customers connect Claude to their business systems across major functions, according to Anthropic's case study. Sales and revenue operations teams use Claude to summarize account activity, update CRM records, and prepare quotes and proposals in real time. IT service management teams deploy Claude-powered agents that handle service tickets and perform basic diagnostics before escalating to humans, which the case study says significantly reduces response times.